**`SpendLimits.Effective.List` in the Anthropic Go SDK (beta)**

`client.Beta.Organization.SpendLimits.Effective.List` lists an organization's effective spend limits. It is a beta method of the Anthropic Go SDK that takes a context and an `anthropic.BetaOrganizationSpendLimitEffectiveListParams` query, then calls GET /v1/organizations/spend_limits/effective. The item type deserves attention: the method returns a `*pagination.PageCursor[anthropic.BetaSpendSummary]`, so the page holds `BetaSpendSummary` values and not `BetaSpendLimit` values.

```go
var query anthropic.BetaOrganizationSpendLimitEffectiveListParams
page, err := client.Beta.Organization.SpendLimits.Effective.List(ctx, query)
// page: *pagination.PageCursor[anthropic.BetaSpendSummary]
```